**Q: I've shipped a WinForms app on the Zoom Video SDK. As I understand it, the WPF flow is the same apart from frame conversion and UI threading. Is that accurate?**

Yes, that matches the Zoom plugin's UI Integration Guide for Zoom Video SDK Windows, in Anthropic's knowledge-work-plugins repository, which calls the WPF flow "Same as WinForms, with these differences". The differences fall in two places.

The C# WPF interop layer receives a `Bitmap` from the C++/CLI wrapper around the native SDK, converts it to WPF's `BitmapSource` type by way of a PNG stream or a `WriteableBitmap`, calls `Freeze()` to make it cross-thread safe, and fires a WPF-compatible event.

`MainWindow` then receives the `BitmapSource` in `OnPreviewVideoReceived`, checks `Dispatcher.CheckAccess()` for thread safety, and sets `Image.Source` to the frame.